**Will Claude actually open a link I paste into a prompt?**

*I'm new to the Claude API. If I put a URL in my message, does Claude read the page, or do I need to tell it to use a tool?*

Claude can read it once you add the web fetch tool to the `tools` array of your Messages API request. Web fetch retrieves the full content of webpages and PDF documents. With the tool available, a model such as `claude-opus-5-6` determines for itself when to fetch, and it does so when the request points at a specific page or document. A URL in the conversation qualifies, and so does a URL in a previous tool result. A prompt like "Summarize this article: `<url>`" triggers a fetch.